`schedule.expression` defines when a Managed Agents deployment fires, in the beta Claude API's `POST /v1/deployments` request. It is a 5-field POSIX cron expression in the order minute, hour, day-of-month, month, day-of-week, so "0 9 * * 1-5" means weekdays at 9am. Day-of-week runs from 0 to 7, with both 0 and 7 meaning Sunday. Extended syntax is not supported: no seconds or year fields, none of the special characters L, W, # and ?, and no predefined shortcuts such as @daily.

```json
"schedule": {"type": "cron", "expression": "0 9 * * 1-5", "timezone": "UTC"}
```